**Microscope images, lab notes and a size check**

A cell biology group, verified through one of Anthropic's programs, wants to send years of notebook entries and microscopy photos in one go and get a written summary. Their developer has a character counter and no idea what limit to set.

Claude Mythos 5 suits the input mix: it takes text and images, and it responds with text only. Its context window holds 1M tokens. On the current tokenizer, which arrived with Claude Opus 4.7, that is roughly 2.5M Unicode characters or 555k words.

A figure of 750k words per 1M tokens may turn up in older notes. It describes models that came before Claude Opus 4.7 and overstates what Claude Mythos 5 fits. All of these conversions are approximate, so the counter should be treated as a rough guide.